During review of OpenTelemetry setup code for the Anthropic TypeScript SDK, one thing to look for is whether anything supplies the `traceparent` and `baggage` headers. The SDK sends them with whichever propagator has been registered. Code that only builds a `TracerProvider` from `@opentelemetry/sdk-trace` has registered none, because that class doesn't do it. The missing line is a call to `propagation.setGlobalPropagator`:

```typescript
import { propagation } from "@opentelemetry/api";
import { CompositePropagator, W3CBaggagePropagator, W3CTraceContextPropagator } from "@opentelemetry/core";

propagation.setGlobalPropagator(
  new CompositePropagator({
    propagators: [new W3CTraceContextPropagator(), new W3CBaggagePropagator()],
  }),
);
```